**Making a model migration stick under infrastructure as code**

For an agent whose definition lives in Terraform configuration, a model change lasts only if the configuration contains it. In Claude Managed Agents (beta), the change is an object holding the new model's ID and the settings to keep, for instance an effort level or an inference geo pin. Add that object to the resource that describes the agent. Skipping this step means the old model returns on the next `terraform apply`, because the Terraform provider reverts the agent's model to what the resource specifies.